A shell command executed during a Claude Code plugin eval can't write outside the run's workspace, can't read your home directory or Claude Code configuration, and can reach only the domains you allowed. A domain is allowed like this:

```bash
claude plugin eval . --allow-tools Bash "WebFetch(domain:example.com)"
```

These limits come from Claude Code's OS-level sandbox, which `claude plugin eval` (v2.1.269 or later) applies to all commands whenever any form of `Bash` grant is present. Without a sandbox backend the runs are refused.